A freelancer pitching a cost overhaul to an auction house, whose lot-description writer runs on Claude, finds measured figures in Anthropic's guidance on cost-reduction searches. Copying them into the proposal as promised results would make the pitch look precise.

Those figures describe other workloads. Numbers quoted for Claude cost-reduction searches reflect measured behavior on representative benchmark evals, except where one is noted as a practitioner report. They are stated so that a developer can anticipate the shape of results, and they should always be re-measured on the app's own eval, the scored test that measures its quality.

The freelancer can use the figures to explain what kind of outcome to expect, then run the search on the auction house's own eval and report those measurements. Before recording any cost, she should confirm prompt-caching health, including a nonzero `cache_read_input_tokens` in responses.